# Postmortem: the footnote panel that stayed empty

**Summary.** A recipe assistant built on Managed Agents through the Claude API shipped with a footnote panel intended to show which recipe supported each answer. The panel never displayed anything.

**Background.** The assistant retrieves recipes and passes them to Claude as `search_result` blocks, content blocks that pair text with a `source` and a `title` for attribution.

**Sequence**

1. The first build placed the blocks in `user.message` events. Managed Agents does not accept search results there, so the team moved retrieval into a custom tool.
2. The second build returned the blocks in a `user.custom_tool_result` event, one of the tool results that can carry them, but left out `citations`. Managed Agents requires that field on each block, so the team added it with `enabled` set to `true`:

```json
{
  "type": "search_result",
  "source": "https://example.com/recipes/focaccia",
  "title": "Focaccia",
  "content": [{ "type": "text", "text": "Rest the dough overnight." }],
  "citations": { "enabled": true }
}
```

3. With valid input in place, the panel parsed `agent.message` events for citations and found none.

**Root cause.** The team read the mandatory `citations` field as a sign that citations would be returned. In Managed Agents the field is needed on input, yet `agent.message` events don't include citations. No setting on the block was wrong in the final build.

**Actions**

- Remove the citation parser from the `agent.message` handler.
- Keep `"citations": { "enabled": true }` on every block sent to the agent.
- For the planned feature that attaches a preselected recipe straight to the user's turn, call the Messages API, which takes `search_result` blocks directly in a user message.